Before pushing her travel itinerary planner to a shared repository, a student deletes her Claude key from the Python file by hand, then pastes it back afterward. She has already forgotten the first step once.

The Anthropic Python SDK makes the ritual unnecessary. Its `Anthropic` client reads the key from the `ANTHROPIC_API_KEY` environment variable by default. Passing `api_key=os.environ.get("ANTHROPIC_API_KEY")` spells out that same default and can be omitted:

```python
from anthropic import Anthropic

client = Anthropic()
```

For a convenient place to store the value, she can use the python-dotenv package and add this line to a `.env` file:

```
ANTHROPIC_API_KEY="my-anthropic-api-key"
```

That way the key is not stored in source control, and her Python file holds no secret to remove.